**As an admin with an API key, I assumed I could push a fix to any plugin in a `manual` marketplace. A colleague says no. Who's right?**

Your colleague is right, because ownership decides it. The Plugins API can upload a version to an organization-owned plugin in a `manual` marketplace. It cannot upload to a member-owned plugin there: the member who owns it stores new versions in claude.ai, so pass the fix to that person.

For the organization-owned case, look at the pin before uploading. A plugin becomes pinned once `served_version_id` is set to choose which version members get. If the plugin is not pinned, members can lose it after your upload because of content scanning.